**Defense Access for Individuals: Multi-Factor Authentication**

The multi-factor authentication (MFA) requirement of Defense Access for Individuals, in Anthropic's Cyber Verification Program (CVP), controls how the holder signs in. The Anthropic account that holds the grant must be reached only through Google or an equivalent identity provider, with MFA enabled from the date access is granted. By December 15, 2026, the account must use phishing-resistant MFA, meaning a security key, a passkey, or a smartcard/PIV, and the individual must not use email magic-link sign-in.